**How to archive a Managed Agents agent on Amazon Bedrock**

A developer who runs Claude Managed Agents on Amazon Bedrock and wants to archive one of those agents sends an HTTP POST request. The path starts with `/anthropic/v1/agents/`, continues with the ID of the agent and finishes with `/archive`, which gives `/anthropic/v1/agents/{agent_id}/archive`. This operation is named Archive Agent (Amazon Bedrock), and it belongs to the beta part of the Claude API reference.